# Worked example: trimming what the Claude Code CLI picks up from VS Code

Mara has the standalone Claude Code CLI installed, which terminal mode requires. She checks the **Use Terminal** box (`claudeCode.useTerminal`) in VS Code's settings, so the Claude icon in her editor opens the CLI and no longer the chat panel.

**What she notices.** After one prompt, the transcript has a line of the form `⧉ Selected N lines from <file>`. A connected CLI attaches the editor selection and the active file's path to every prompt, and that line marks a prompt that included a selection.

**First adjustment: one file.** Her project has a `.env` file, so she adds a `Read` deny rule for its path. Claude Code applies the rule to selected text and to the open-file notice, though only on a best-effort basis.

**Second adjustment: every file.** Later she decides to limit editor context across the board. One setting is not enough for this, so she turns off both **Attach Selection** and **Attach Open File**.

**Third adjustment: errors and warnings.** Claude reads VS Code diagnostics through a tool whose name depends on the interface: `mcp__ide__getDiagnostics` in the CLI, and `mcp__claude-vscode__getDiagnostics` in the chat panel, where it requires Claude Code v2.1.285 or later. Mara may switch back to the chat panel, so she denies both in `~/.claude/settings.json`:

```json
{
  "permissions": {
    "deny": [
      "mcp__ide__getDiagnostics",
      "mcp__claude-vscode__getDiagnostics"
    ]
  }
}
```